An existing Anthropic commitment and pay as you go are the two ways to cover Claude usage on the Gumloop AI agent platform once Anthropic is billing for it. That happens through linked billing, a beta feature for customers whose Claude Platform organization Anthropic bills directly. Gumloop's Claude Marketplace listing warns that "Some credits can’t be used," and that a Gumloop subscription, if one is charged, comes as a separate bill.